**Q: We run a nightly batch job and a chat backend as two Okta service apps. Both sit on the same authorization server, so one federation rule for the Claude API should cover them, right?**

Create two rules instead. For Workload Identity Federation (WIF) with Okta, the recommended practice is a separate Anthropic federation rule for each service app, not one rule shared among apps. In the batch job's rule, set `subject_prefix` to the batch app's full Client ID; in the backend's rule, use the backend's Client ID. Neither value gets a trailing `*`. Don't stretch a single rule over both by dropping `subject_prefix`: apps on one Okta authorization server share an issuer, so that rule would match every service app registered there.